**Lookup guide: start from an object's prefix in an EFS bucket**

Someone browsing a customer-held Amazon S3 bucket for Enterprise Frontier Safeguards (EFS) on Claude Platform sees prefixes rather than roles. This guide covers four roles in Anthropic's review-only Terraform file: media-erasure, verify, transcripts and review. The file a customer actually runs comes from the **Connect storage** dialog box. Permanent deletion here means `s3:DeleteObjectVersion`, and a source identity is the `aws:SourceIdentity` value that a statement tests.

- **`media/*`, `safeguards-data/media/*`**: media-erasure can delete versions permanently.
- **`verify/*`, `safeguards-data/verify/*`**: `ProbeUnderVerifyPrefix` lets the verify role write a setup probe, read it back with `s3:GetObject` or `s3:GetObjectVersion`, and delete it, versions included.
- **`transcripts/*`**: the transcripts role deletes versions with source identity `anthropic-efs-transcripts-removal`.
- **`transcripts/test-setup/*`**: this is the second probe area and the only place that `anthropic-efs-transcripts-check` reaches. That identity writes its probe, lists its versions and deletes it, permanently too, but cannot read it.
- **`review-cases/*`, `review-summaries/*`, `review-notices/*`**: the review role deletes versions with `anthropic-efs-review-removal`.
- **`review-responses/*`**: the review role only reads (`ReviewReadsCasesAndResponses`, `s3:GetObject`) and lists (`ReviewListsCasesAndResponses`, `s3:ListBucket`), under any identity except `anthropic-efs-review-removal`. Its policy has no write, delete or version listing here.
- **`inventory/*`, `safeguards-data/inventory/*`**: the verify role can list these with `s3:ListBucket`, but it can open only `manifest.json` and `manifest.checksum` files.

None of the four roles can permanently delete outside its own prefixes. The verify policy grants no object access under `slab/`, `media/`, `transcripts/` or any review prefix.